**Keeping runner configuration in Kubernetes**

Priya, a platform engineer, runs Claude Code cloud sessions on her company's Kubernetes cluster. Her team rebuilds the container image every time a shared skill changes, and she would rather keep those files as cluster objects.

Claude Code self-hosted environments (public beta on Team and Enterprise plans) support this on Linux from Claude Code v2.1.339. The runner, the process she deploys to execute sessions, seeds each session's config from its host config directory, `~/.claude` by default. Priya can mount a Kubernetes ConfigMap or Secret read-only at that directory, or at or below a Claude Code folder inside it, such as `hooks/` or `skills/`.

Credentials must stay out of the volume, even when it is a Secret, because sessions can read its files. The runner snapshots the directory once at startup, so she restarts the runner after a change.